Before you turn on a library option that links accounts by email, confirm that it does everything Step 5 of the Sign in with Claude beta requires for creating or linking an account. For example, when an account already has the address and the ID token's `email_verified` claim is absent, the user must log in to that account once to prove ownership. If the authentication library misses any such rule, don't let it link by address. Handwritten code needs the same care: do not perform an upsert (insert-or-update) keyed on the email address.